Getting from backlog to production in 48 hours was the challenge League set its teams in March. CTO and co-founder Dan Galperin distinguished the event from a hackathon and described the brief this way: "go into your backlogs, take real problems, and see if you can get from the backlog to production in 48 hours." Real fixes and features shipped that week, and the pace became the expected one at the healthcare company, as Anthropic's Claude Enterprise case study recounts. League named the event the Accelatron.